**One discovery experience across Claude and Claude Code**

The single discovery experience is something Anthropic announced as upcoming in its September 25, 2026 post "Build plugins for Claude." The post stated: "Over the coming weeks, one discovery experience will roll out across Claude and Claude Code." The statement came alongside the launch of the directory submission portal, through which developers submit plugins to the Claude directory.